Bulk work raises a cost question for any Claude application: which model's rate should apply to all that volume? As an example, a research task might involve summarizing many separate articles. One common answer has a coordinating model pass those summaries to lower-cost models, so the cheaper rate covers most tokens while a frontier model remains part of the design. The coordinating model is the orchestrator, the lower-cost models are its workers, and together they form the orchestrator-worker pattern.